**Q: `_meta` is required on MCP completion requests, fine, but what do I actually put inside it?**

In the Model Context Protocol (MCP) schema version 2026-07-28, the `_meta` of a `completion/complete` request is a `RequestMetaObject`. The specification's examples for this request fill it with three keys, each prefixed `io.modelcontextprotocol/`:

```json
{
  "io.modelcontextprotocol/protocolVersion": "2026-07-28",
  "io.modelcontextprotocol/clientInfo": {
    "name": "ExampleClient",
    "version": "1.0.0"
  },
  "io.modelcontextprotocol/clientCapabilities": {}
}
```

The first gives the protocol version string `2026-07-28`, the second gives a client `name` and `version` (`ExampleClient` and `1.0.0` in the examples), and the third, for client capabilities, is an empty object there. The whole object sits at `params._meta`, beside `ref` and `argument`.